**The email-agent demo from Anthropic's Agent SDK demos calls its listeners "recursive". I assumed that meant functions calling themselves. Is that it?**

No, the word describes a loop between code and AI. In the email-agent demo (`anthropics/claude-agent-sdk-demos`), you write a listener, a TypeScript file that reacts to email events. That code spawns a Claude subagent with `context.callAgent()`. The subagent returns structured data validated against the schema you supplied, and your code then makes its decisions from that analysis. The cycle can repeat as needed, because any listener can spawn multiple agents. So "recursive" refers to code calling AI whose output feeds back into the code. Note that the demo's Finance Email Labeler example labels its `callAgent()` version as applying "when callAgent is implemented".